"Give me whatever is the most powerful thing Anthropic has," says the lead engineer at a bridge-inspection firm, who wants a tool that reasons over long structural reports. No model name comes with the request.

For the Claude API, that wording points to Claude Fable 5.2, whose model ID is `claude-fable-5-2`. Both "most powerful" and "most capable model" resolve to it, and so do the names "fable" and "fable 5.2". Claude Fable 5.2 is an active model with a 1M context window and 128K maximum output.

The developer can read those limits live through the Models API in the Python SDK before sizing the report uploads:

```python
m = client.models.retrieve("claude-fable-5-2")
m.max_input_tokens  # context window
m.max_tokens        # max output tokens
```